**Question:** I'm new to this. Which kinds of jobs actually suit the Claude browser extension?

**Answer:** Claude in Chrome, available on paid plans in the Chrome browser, fits three kinds of work best:

- **Acting on a specific website:** filling forms, clicking buttons, navigating an interface, or making changes to a live page.
- **Repeating a well-defined workflow:** running a proven process again through a skill or shortcut, meaning a workflow you have saved for reuse.
- **Targeted tasks that depend on your access:** gathering information behind a login, or doing something that uses your permissions.

Cleaning up your inbox is a typical example. It happens on one specific site, sits behind your login, and can be repeated the same way next time.